The 1-hour duration is an alternative cache lifetime in Claude's prompt caching, the feature that reuses a cached prompt prefix from a recent request to cut processing time and cost. The default lifetime is 5 minutes, and this option makes it 1 hour. The longer lifetime has a price: writing to the cache costs more than it does with the 5-minute default.